Beautiful.ai MCP is a connector listed in the Claude marketplace under the tagline "Build and edit presentations". The listing describes it as the Beautiful.ai connector for the Beautiful.ai plugin. Its job is to build presentations and edit them together with the user, and that work takes place inside the chat.